**A mistyped mail account name in self-hosted Managed Agents**

One wrong character in a mail user name, such as `risk-alert` typed for `risk-alerts`, is the kind of mistake to look for when a mail server sends back `535`. The password is the other suspect. On a self-hosted Claude Managed Agents server, review `mail.username` and the password in `CMA_MAIL__PASSWORD`, correct the bad value, and do a server restart. The log line for this case contains `the server answered 535`, and `check-mail` shows that message too.